A `400 invalid_request_error` on a Fable request can come from the organization's retention setting. Organizations on zero data retention, or ZDR, receive that error from Claude Fable 5, Claude Fable 5.1 and Claude Fable 5.2. For the two newer models the requirement is 30 days of retention, attached to their status as Covered Models. Express authorization from Anthropic is the only route to using Claude Fable 5.1 under ZDR.